# Worked example: fetching only what search finds

A developer using the Claude API beta Messages endpoint (`POST /v1/messages`) wants a research assistant that fetches pages turned up by web search and nothing else.

The first entry in `tools[]` declares search. Its `type` is a dated version, here `"web_search_20260209"`, and its `name` is `"web_search"`, the same name that `"web_search_20250305"` uses. The model calls the tool by this name.

The second entry declares fetch with `type` `"web_fetch_20250910"` and `name` `"web_fetch"`. Of its optional fields (`allowed_callers`, `allowed_domains`, `blocked_domains`, `cache_control`, `citations`, `defer_loading`, `max_content_tokens`, `max_uses`, `strict`, `url_sources`), this task calls for `url_sources`, which selects the sources of fetchable URLs.

```json
[
  {"type": "web_search_20260209", "name": "web_search"},
  {
    "type": "web_fetch_20250910",
    "name": "web_fetch",
    "url_sources": {
      "client_tool_results": {"type": "none"},
      "user_input": {"type": "none"},
      "server_tool_results": {
        "type": "only",
        "tools": [{"type": "tool_reference", "name": "web_search"}]
      }
    }
  }
]
```

Both `client_tool_results` and `server_tool_results` accept four variants, and it helps to trace each one for the server key. Results from just two server tools, `web_search` and `web_fetch`, can ever contribute URLs. Choosing `{"type": "all"}` would let every result of both contribute, while `{"type": "none"}` would let neither. The `only` filter above admits the named tool's results alone, so search results count and fetch results do not. An `except` filter naming `web_fetch` would admit everything but that tool's results, which again leaves `web_search` as the contributor.